**Q: The review crew's comment shows a risk level and says how many people should approve. Which files produce that, and which handle the output and follow-up pushes?**

Four files of the pr-review-crew quickstart (anthropics/claude-quickstarts) cover this. `triage.py` sets the risk tier and how many people approve; the demo's comment, for instance, shows "Risk: medium." and says one person other than the author approves it. The README groups the other three. `report.py`, `land.py` and `earlier.py` cover the comment and `report.json`, how fixes go out, and what a later push to the pull request carries over. The `report.json` file lists every finding and why it stood or not.